"How people check Claude's work", an Anthropic Education Report from September 2026, reports two participant counts. A total of 129 Claude Academy participants started an interview with Anthropic Interviewer, the Claude-powered qualitative interviewer used for the study. Of those, 94 fully completed it. A complete interview included the survey module, the structured part of the conversation that accompanied the open-ended accounts of recent work with Claude.